An entry in Claude Desktop's `ssh.log` saying that the program gave no answer can appear on a Windows device that uses an OpenSSH client installed under the user's `AppData\Local` folder (Claude Desktop 4.4212.0 or later). In one case that produces it, the built-in SSH client attempts the SSH remote session in place of the client named in `sshClientPath`. The connection fails outright if `ssh-keygen.exe` in the client's folder is blocked along with the client. Both outcomes come from an application control policy that blocks the per-user client.